**Setup notes: building a spreadsheet for Claude prompt caching costs**

A cost sheet for prompt caching, which reuses cached prompt prefixes, needs more structure than one price per model. All figures below are per million tokens.

**Use two write columns.** The cache has two lifetimes (TTLs): 5 minutes by default, and 1 hour when that is too short. The longer one costs more to write. Claude Sonnet 5.6 shows the spread, with $2 base input, $2.50 for a 5-minute write and $4 for a 1-hour write.

**Give Claude Haiku 5.5 two rows.** For prompts up to 100,000 tokens, 5-minute writes are $0.125, 1-hour writes $0.20 and hits $0.01. Longer prompts pay $0.625, $1 and $0.05. Claude Haiku 4.5 needs one row only: $1 input, $1.25 and $2 writes, $0.10 hits, $5 output.

**Do not merge the Fable and Mythos generations.** Versions 5.1 and 5 look alike at $10 input, $12.50 and $20 writes and $50 output, yet hits are $0.25 on 5.1 and $1 on 5. Claude Fable 5.2 and Mythos 5.2 list $8 input, $10 and $16 writes, $0.20 hits and $40 output. Flag Mythos 5.2, 5.1 and 5 as limited availability.

**Add a platform column for retired models.** Claude Opus 4.1 remains only on Bedrock and Claude Models on Google Cloud (Google managed), while Claude Opus 4 and Sonnet 4 remain only on that Google managed offering. Claude Sonnet 4.5 survives only on Amazon Bedrock (bedrock-runtime). Both Opus rows read $15 input, $18.75 and $30 writes, $1.50 hits and $75 output. Both Sonnet rows read $3, $3.75, $6, $0.30 and $15.